**`includePartialMessages` (TypeScript Agent SDK)**

`includePartialMessages` belongs to the `Options` configuration object that the TypeScript Agent SDK's `query()` function accepts. Its type is `boolean` and its default is `false`. With the value `true`, the stream of messages that `query()` yields includes partial message events. Leaving the option unset keeps the default, so those events are not included.

```typescript
import { query } from "@anthropic-ai/claude-agent-sdk";

for await (const message of query({
  prompt: "Hello",
  options: { includePartialMessages: true },
})) {
  console.log(message);
}
```